Exhausted compile time and a busy compiler are separate reasons why a Claude structured outputs request with a JSON output schema can fail ahead of Claude running. When an organization has used its share of compile time, the reply is a 429 `rate_limit_error` coded `schema_compilation_rate_limit_exceeded`, except on Claude Models on Google Cloud (Google managed) and Amazon Bedrock, which return a 529 error for that case. When the API is occupied compiling schemas, the reply is a 529 `overloaded_error`.